`event_delta` delivers incremental content for an event being previewed on a Claude Managed Agents (beta) stream that opted in to previews. Its `event_id` field (`eventId` in Java, `eventID` in PHP, `EventID` in C# and Go) identifies the previewed event. The companion type, `event_start`, signals that generation has begun and carries the upcoming event's `type` and `id` (`Type` and `ID` in C# and Go). Neither is persisted; both appear on the stream alone. Their names also break from the `{domain}.{action}` convention that persisted event types follow.